**Q: After our bucket is hooked up to Enterprise Frontier Safeguards, what does an admin need in order to look at it, rename it, or remove it later?**

On Claude Platform on AWS, four `aws-external-anthropic` IAM actions cover existing storage destinations for Enterprise Frontier Safeguards (in beta). A custom policy allows each on `Resource: "*"`.

| Task | Action |
| --- | --- |
| View one destination | `GetAccountExternalStorage` |
| List your destinations | `ListAccountExternalStorages` |
| Change a display name | `UpdateAccountExternalStorage` |
| Delete a destination | `DeregisterAccountExternalStorage` |

The list action is plural and the other three are singular. Deleting a destination leaves your S3 bucket in place. Removal also has a limit: once a workspace uses the bucket, you can't delete its storage destination.